After connecting an Amazon S3 bucket and an encryption key to the Claude workspace behind a warehouse robotics help desk, the team lead is asked a simple question in standup: who is touching them?

For Enterprise Frontier Safeguards (EFS), in beta on Claude Platform, the organization answers that from its own logs.

- **S3 bucket:** in AWS CloudTrail **Event history** in `us-east-2`, each `AssumeRole` call into the IAM roles that setup created should come from the Anthropic AWS account named in the setup file.
- **Customer-managed key:** once the key takes effect, each call in its audit log from outside the team should come from the identity named on the setup page for the key's service.

If the lead finds any other caller in either log, the step to take is contacting the company's Anthropic account team.